**Administrator questions about unexpected results from Claude Code managed settings**

*Which of our sources did this machine actually combine?*
Run `/status` in Claude Code on that machine and read the `Setting sources` line.

*We set `managedSourcesBehavior` to `"merge"`, and `permissions.allow` has rules that our top source never listed. Why?*
The `"merge"` mode, available in Claude Code v2.1.242 or later, lets every admin source contribute. List keys such as `permissions.allow` and `sandbox.network.allowedDomains` collect entries from all of them, so a lower source can supply extra rules.

*Our highest source sets a loose value for a lock, yet the strict one applies.*
Under `"merge"`, lock keys take the strictest value that any source sets. Examples are `allowManagedPermissionRulesOnly`, `permissions.disableBypassPermissionsMode`, `availableModelsMatch` and `crossSessionInbound`. A looser value applies only when no source sets a strict one, and then only if it comes from the highest source.

*Our `modelOverrides` value has no effect under `"merge"`.*
Look at `availableModels`, the key it pairs with. Claude Code normally uses `modelOverrides` from the highest source that sets it. If a higher source sets `availableModels` and omits `modelOverrides`, Claude Code ignores `modelOverrides` from every source.

*A developer started working before our server-managed settings were fetched.*
That can happen while the managed Boolean `forceRemoteSettingsRefresh` is unset or `false`. Setting it to `true` blocks CLI startup until a fresh fetch succeeds, and Claude Code exits if the fetch fails. The `claude auth` subcommands and sessions that don't fetch server-managed settings are not blocked.

*A session exited at startup, though we never set `forceRemoteSettingsRefresh`.*
Check whether it was a Cloud gateway session. That kind of session waits even with the key unset, and it exits when the gateway can't be reached.